If an AI understands applications well enough to test them, why not have it build them? That question came up on day one of Y Combinator for a company that had so far made an AI-powered quality assurance (QA) testing product, whose agents navigated web applications, understood their interfaces and checked functionality. It pivoted right away. The company was Emergent, now a Claude customer, whose co-founder and CEO Mukund Jha counts the testing product as the first of its "three lives."